**Q: What exactly do I ask our certificate admin for? We're going with "Your own server certificate" on a Claude Enterprise MCP tunnel running under Docker Compose.**

Ask for three files. The first is `ca.crt`, the certificate of a self-signed root certificate authority (CA) that is created in your own certificate system. It has to satisfy all of the tunnel's CA certificate requirements, and it should be dedicated to the tunnel.

The other two are `tls.crt` and `tls.key`, the server certificate and key for the tunnel's proxy (`mcp-proxy`). That pair must be issued directly from the root CA and meet all of the server certificate requirements. When a CA made for this option is already active on the tunnel, use its `ca.crt` and request only the server pair.